A head of HR has leadership's backing to scale back a perk described in the employee handbook, and she wonders whether the assistant will refuse to process an edit that takes something away from staff. Under the handbook-updates skill in Anthropic's employment-legal plugin, it is not meant to. Step 5, the promise check, asks whether the change reduces something the old version promised. If it does, the instruction to Claude is: "Flag this. Don't block it — but flag it." The flag exists because, according to the skill, some states treat handbook policies as contractual. In the output, the "Promise check" heading carries the flag together with a jurisdictional risk note. Approval stays with people: the skill states that HR or legal leadership approves handbook changes.